# Quiz: which AWS region does the Claude request go to?

Each case below involves Claude on Amazon Bedrock's `bedrock-runtime` endpoint. Predict the outcome, then read the answer.

**Case 1.** A Python program builds `AnthropicBedrock()` from the `anthropic` package without `aws_region`. No region variable is set, but `~/.aws/config` names a region.

*Answer:* That region is used. The Python SDK checks `AWS_REGION` / `AWS_DEFAULT_REGION` first, then the region configured for the boto3 session or AWS profile, which includes `~/.aws/config`.

**Case 2.** The same Python program runs in a container where none of those places supplies a region.

*Answer:* The SDK raises `ValueError`, because no region can be resolved.

**Case 3.** A TypeScript program using `AnthropicBedrock` from `@anthropic-ai/bedrock-sdk` omits `awsRegion`. `AWS_REGION` is unset, and `~/.aws/config` names `us-west-2`.

*Answer:* The request goes to `us-east-1`. The TypeScript SDK reads `AWS_REGION`, falls back to `us-east-1`, and does not consult `~/.aws/config` for the region.

**Case 4.** A developer runs the latest version of `ant`, Anthropic's CLI, with `--bedrock-region` in a shell that also exports `ANTHROPIC_API_KEY`.

*Answer:* The request may not reach Bedrock at all. The flag, like the `ANTHROPIC_BEDROCK_REGION` variable, points `ant` at `bedrock-runtime`, but the API key takes precedence. So do `ANTHROPIC_AUTH_TOKEN`, a profile from `--profile` or `ANTHROPIC_PROFILE`, Workload Identity Federation variables, and settings for other cloud platforms. All of them should stay unset.

**Case 5.** How can that developer verify the destination without sending a message?

*Answer:* They run `ant auth status` with the same region setting and check that the `Bedrock` row is marked `(active)`.